**ngrok plugin for Claude**

The ngrok plugin has a listing in the Claude marketplace on claude.com, at claude.com/marketplace/plugins/ngrok-mcp, and an "Add to Claude" link on that page adds it to Claude. The listing sums up the plugin in one line: "Put your apps, APIs, agents and devices online securely: add login, block bad traffic, debug every request." That line names four kinds of things to expose (apps, APIs, agents and devices) and three means of handling them securely, which are login, traffic blocking and request debugging.